`ValidationException` about the retention mode calls for two actions when Amazon Bedrock returns it during zero data retention (ZDR) setup. It can appear on a test request to a model that the allowed-modes check didn't find, sent after the account's mode became `none`. First, set the account back to the mode it had earlier. Second, contact your Anthropic account team. The earlier mode is the one you noted before the change, which on the `bedrock-runtime` endpoint comes from this AWS CLI command:

```bash
aws bedrock get-account-data-retention --region us-east-1
```